**Organization settings > Tunnels** in claude.ai is the page where an Owner of a Claude Enterprise organization makes a new MCP tunnel by clicking **Create tunnel** and entering a name. Choose that name carefully, since it can't be changed later. The new tunnel has two identifying values to copy: a **Tunnel ID** that starts with `tnl_`, and a **Domain** in the form `abc123.tunnel.anthropic.com`.